# How to Give Claude the Context of a Legal Team

Claude for legal teams, from Anthropic, is set up so that a team can supply its own knowledge at the start. Anthropic says it designed the offering with input from in-house teams, law firms and legal tech partners. These steps follow the ways of adding context that it provides.

1. **Pick a legal artifact.** These are ready-made templates, open to editing, for work such as scanning regulatory change, reviewing contracts and tracking renewals.
2. **Ask Claude to tailor it.** A team can also add its own data and plugins to make the artifact its own.
3. **Add a legal plugin where one fits.** Each plugin bundles tools, skills and integrations that tune Claude to an industry.
4. **Drop in playbooks and guidelines.** With them, Claude knows the organization and its preferences on day one.
5. **For incoming questions, set up the "one front door" artifact.** It needs the team's approved guidance and a record of who covers what. Colleagues then ask in plain words. Routine questions are answered straight away, and the rest reach the right lawyer with a status that can be tracked as on time, at risk, late, or waiting on the requester.

For a single case, one user quoted by Anthropic described a similar habit. This person had virtually no coding background and built a litigation platform on Claude for a real trial. What made the difference, the user said, was onboarding Claude as one would a partner joining mid-case, by handing over the chronology, key excerpts and themes, and treating it as a member of the case team.